Hoping to see what a sales-proposal drafting tool had been asked, a developer opens his company's bucket and finds objects he can't make sense of. The workspace uses Enterprise Frontier Safeguards (EFS), in beta on Claude Platform, and he had picked this bucket under **Sealed Safety Data storage**.

That setting determines the destination for Sealed Safety Data, meaning prompts, responses and model reasoning. Anthropic encrypts this data in its own format. His team has no way to read it, and owning the bucket doesn't change that.

The setting is still mandatory at creation: the Claude Console won't create an EFS workspace unless a bucket is selected under **Sealed Safety Data storage**. For material the team can read, the relevant control is a different one, **Safety Case and Transcript storage**, which receives Transcripts and Safety Cases.